**Q: In an Agent Skills eval workspace, what belongs in `with_skill/` and `without_skill/`? And does `benchmark.json` go in there too?**

Those two directories hold the results of one test case's run with the skill and its baseline run without it, and both contain the same three items:

- `outputs/`: the files produced by the run
- `timing.json`: tokens and duration
- `grading.json`: results of the assertions, which are the pass/fail checks on the output

`benchmark.json` does not go there. It contains aggregated statistics and sits higher up, directly in the `iteration-N/` directory that covers one pass through the full eval loop. For a skill named `csv-analyzer`, the paths look like this:

```
csv-analyzer-workspace/iteration-1/eval-top-months-chart/with_skill/timing.json
csv-analyzer-workspace/iteration-1/benchmark.json
```